**Can I narrow the proxy down to a single backend address?**

*By default I assume it does no IP checks. I'd like it to talk to one host only.*

Checks are already on. The MCP tunnel proxy (Claude Platform, research preview) validates upstream IPs by default, because `upstream.disable_ip_validation` is `false`. The permitted set comes from `upstream.allowed_ips`, which defaults to the RFC1918 private ranges. That field accepts IPv4 CIDR ranges or single addresses, so listing your one host's IPv4 address there gives you the restriction you want. Don't add `upstream.disable_ip_validation` alongside it: the two fields are mutually exclusive, and `disable_ip_validation` does the opposite of narrowing, since it turns upstream IP validation off entirely.